**Q: What kind of work makes a good first test of Claude at a financial firm, and what should we keep out of the pilot?**

Pick work that is document-heavy and standard-shape, says Anthropic's Claude adoption roadmap for financial firms, and avoid piloting Claude on novel or high-stakes work.

For the front office, its examples are creating the first draft of a research note, a pitch book section or a credit memo. For the back office, it suggests a KYC (know your customer) file review, a regulatory filing or a claims summary. These are offered as possibilities, and the selection is made in the foundation phase, before the pilot starts.